**Upgrading to Claude Opus 4.8 from an earlier Opus. I never touched the effort setting before. Safe to keep ignoring it?**

It deserves attention this time. The effort parameter in the Claude API tunes Claude's intelligence against token spend, letting you give up some capability in exchange for faster responses and lower cost. Claude Opus 4.8 has five levels: `max`, `xhigh`, `high`, `medium` and `low`. Effort is likely to be more important for Claude Opus 4.8 than for any prior Opus model, so experiment with it actively as part of the upgrade. Run your real tasks at several levels and compare token usage and answer quality before you settle on one.